Four hours of grace for a silent worker comes from `CLAUDE_ASYNC_AGENT_STALL_TIMEOUT_MS`, long responses from `CLAUDE_CODE_MAX_OUTPUT_TOKENS`, and foreground sub-agents from `CLAUDE_CODE_DISABLE_BACKGROUND_TASKS`, which turns background tasks off:

```json
{
  "env": {
    "CLAUDE_CODE_MAX_OUTPUT_TOKENS": "128000",
    "CLAUDE_CODE_DISABLE_BACKGROUND_TASKS": "1",
    "CLAUDE_ASYNC_AGENT_STALL_TIMEOUT_MS": "14400000"
  }
}
```

Placed in `~/.claude/settings.json`, or in the run directory's `.claude/settings.json` to confine it there, this block is the setup requested by Anthropic's math-proof plugin for Claude Code. Because it changes all sessions that read that file, users should take it out once they no longer use math-proof.